The Verification Portal, Anthropic's site for program applications, needs details on two people when a company using Claude applies from a software vendor's link. One is the applicant, who supplies a government ID and a selfie, a step that's needed only if that person hasn't yet verified their identity in the portal. The other is the security contact, who has to be reachable 24/7 and on the company's email domain.